The MCP connector lets the Messages API connect to remote Model Context Protocol (MCP) servers without a separate client, and it is offered on four platforms. They are the Claude API, Claude Platform on AWS, Claude Models on Google Cloud (Anthropic managed), and Microsoft Foundry. The status is the same on each of the four: the feature is in beta.